# Decision guide: `skill://` or a domain-native scheme?

An MCP server that serves Agent Skills under SEP-2640 (the Skills Extension, created 2026-04-23, status Final, with the current MCP specification authoritative for later changes) has to pick a URI scheme for the skill files it exposes as resources.

**The default is `skill://`.** Servers SHOULD use it.

**A scheme native to your domain is permitted.** A server MAY serve skills under such a scheme instead, for example:

```
github://owner/repo/skills/refunds/SKILL.md
```

No scheme is privileged, so the choice leaves the following points unchanged.

*The structure stays.* The skill path, meaning the segments that locate the skill directory, must end in the skill's name, and `SKILL.md` must be written out in the URI. That last segment MUST equal the `name` in the `SKILL.md` frontmatter, echoing the Agent Skills rule that `name` matches the parent directory. In the example above the name is `refunds`, visible with no need to read the frontmatter.

*Enumeration stays.* The `skills/list` method covers a server's skills under whichever scheme they use.

*Recognition stays.* Choosing `skill://` does not cause hosts to treat a resource as a skill, because a host MUST NOT infer that from any scheme. Hosts rely on a `skills/list` entry, which is the authoritative record, or on an explicit reference (from server `instructions`, another skill or the user) that `skills/get` confirms. The server answers that call for a skill it serves and errors for anything else.

**`skill://` does not need a real hostname.** The first segment, such as `acme` in `skill://acme/billing/refunds/SKILL.md`, lands in the authority component under RFC 3986. It carries no special semantics, and clients MUST NOT try to resolve it through DNS or the network.